**The `model` field in Claude Code `SessionStart` input**

`model` is an optional field in the JSON that Claude Code passes to a `SessionStart` hook, the hook event that runs when a session starts or resumes. It contains the identifier of the active model, as in `"model": "claude-opus-5"`. Claude Code can leave it out, for example after `/clear` or when conversation recovery restores a session, so a hook should test whether the field exists before it reads the value.